**Q: We need to swap the OAuth client secret Anthropic has for our directory connector. I've looked through the listing metadata fields and don't see it anywhere.**

Sign-in settings live in their own section. In the Claude developer portal at claude.ai/directory/manage, open your listing's submission detail page and find **Connection & authentication**. Click **Edit authentication** or **Author authentication**; use whichever of the two buttons that section displays.

This is where you change how users sign in to your directory-listed remote MCP server, and that includes the OAuth client ID and secret that Anthropic holds for it. The metadata fields you were searching cover things like the tagline, description, and icon, not authentication.